**Which part of the request broke the prompt cache?**

A prompt-cache miss on the Claude API can trace back to a different model, an altered system prompt, a changed set of tools, or a modified message history. On platforms with cache diagnostics, the server can say which of these differed between two consecutive requests. Opt in by sending a `diagnostics` object each time, with `previous_message_id` set to `null` at first and to the prior response's `id` afterward. From the second turn on, read the location of the divergence from `diagnostics.cache_miss_reason.type`.